The Claude Messages API has had looser rules for ordering `user` and `assistant` turns since October 8, 2024. Consecutive `user` messages, or consecutive `assistant` messages, are combined into a single message where they previously caused an error. The API also no longer requires the first input message to be a `user` message.